**How to load a Claude API key in a Python project without committing it**

An environment variable lets a Python application read its Claude API key while the key stays out of the source code. For local work, the `python-dotenv` package loads the variable from a `.env` file.

1. Create a file named `.env` in the project directory.
2. Add `.env` to the source control ignore file, which is `.gitignore` for git. This is required when secrets are stored locally with dotenv, because it prevents the key from being distributed publicly by accident.
3. Put the key in `.env`:

```
ANTHROPIC_API_KEY=your-api-key-here
```

4. Install the package:

```
pip install python-dotenv
```

5. Read the key in the script:

```python
from dotenv import load_dotenv
import os

load_dotenv()
my_api_key = os.getenv("ANTHROPIC_API_KEY")
```

**When you deploy.** In cloud environments, prefer encrypted secret storage to dotenv files. The cloud provider's secret management solution can pass the key to the application through an environment variable. Some providers offer several ways to inject variables securely, so follow your provider's documentation.

**Which key goes in the file.** If possible, keep different keys for development, testing and production, and put the development key in your local `.env`. Separate keys let you match usage to each internal use case. Should one of them be compromised, you can disable that use case alone and limit the damage.

**Checking your work.** Make secret scanning a regular part of the development workflow. Checking repositories for accidentally committed secrets catches Claude API keys and other sensitive information that ended up in source control.